A wedding planning assistant talks to a Model Context Protocol (MCP) server through its own client connection. The server offers a seating-chart function, a saved "vendor email" prompt, a short venue description and a long catering contract. Before coding, the developer lists what must be translated into Claude API shapes.

The Anthropic SDK's client-side MCP helpers cover four conversions, and each item on that list maps to one of them:

1. MCP tools become Claude API tools for the SDK's tool runner, which executes tool calls automatically. This handles the seating-chart function.
2. MCP prompt messages become Claude API messages, which handles the vendor email prompt.
3. An MCP resource becomes a Claude API content block, so the venue description can sit inside a message.
4. An MCP resource becomes a file object for upload, which suits the catering contract.

Helper names differ by SDK language.